# Worked Example: A Document Server with Read and Edit Tools

This example uses version 1 of the MCP Python SDK to build a Model Context Protocol (MCP) server that reads and updates documents held in memory.

**1. Install version 1.** The `FastMCP` import used below fails on version 2, so pin the package with `uv add "mcp[cli]<2"`, or with `pip install "mcp[cli]<2"`.

**2. Create the server and its data.** Keys are document IDs and values are content strings.

```python
from mcp.server.fastmcp import FastMCP
from pydantic import Field

mcp = FastMCP("DocumentMCP", log_level="ERROR")

docs = {
    "report.pdf": "The report details the state of a 20m condenser tower.",
    "plan.md": "The plan outlines the steps for the project's implementation."
}
```

**3. Add the read tool.** The decorator receives the tool's name and description, and the parameter gets a type hint plus a `Field` description. The function is called `read_document`, but the tool is named `read_doc_contents`.

```python
@mcp.tool(
    name="read_doc_contents",
    description="Read the contents of a document and return it as a string."
)
def read_document(
    doc_id: str = Field(description="Id of the document to read")
):
    if doc_id not in docs:
        raise ValueError(f"Doc with id {doc_id} not found")

    return docs[doc_id]
```

An unknown ID raises a `ValueError` before the lookup runs.

**4. Add the edit tool.** It accepts three strings and performs a find-and-replace with Python's built-in `replace()`.

```python
@mcp.tool(
    name="edit_document",
    description="Edit a document by replacing a string in the documents content with a new string."
)
def edit_document(
    doc_id: str = Field(description="Id of the document that will be edited"),
    old_str: str = Field(description="The text to replace. Must match exactly, including whitespace."),
    new_str: str = Field(description="The new text to insert in place of the old text.")
):
    if doc_id not in docs:
        raise ValueError(f"Doc with id {doc_id} not found")

    docs[doc_id] = docs[doc_id].replace(old_str, new_str)
```

With `old_str` set to `20m` and `new_str` set to `25m`, the entry for `report.pdf` then describes a 25m condenser tower. The `old_str` description warns that the match must be exact, whitespace included.